**Where do I control how often Claude asks before touching my files or running commands?**

That's governed by the permission mode. In the Code tab of Claude Desktop, the mode decides whether Claude checks with you before it edits files, before it runs commands, or both. The main choices are Manual, Accept edits, Plan, Auto, and Bypass permissions.

Two controls can change it, and you use whichever your window shows: the mode selector in the row beneath the prompt box, or **Permission mode** inside the prompt box's **+** menu. You can switch partway through a session. Not every mode is always offered: cloud sessions support only Accept edits, Plan, and Auto, and Enterprise admins are able to restrict which modes are available.